**Two ways to bring Claude Code under Anthropic's BAA on Claude Enterprise**

An organization that has enabled HIPAA but has neither applied the HIPAA configuration nor enabled zero data retention (ZDR) for Claude Code gets no Business Associate Agreement (BAA) coverage for Claude Code. Either measure fixes that: the Primary Owner can apply the HIPAA configuration, or a qualified account can have ZDR enabled. The surfaces that accept both options are the Code tab of Claude Desktop and Claude Code in the terminal when the member signs in through Claude Enterprise.